**Isn't `"drop_block"` always the easiest fix for invalid thinking blocks on the Claude API? When would I edit the history myself?**

Setting `prefix_mismatch_behavior` to `"drop_block"` makes the API drop thinking that fails the prefix check, but three situations call for removing blocks by hand.

First, you may be unable to send the setting, which needs the beta header `thinking-binding-controls-2026-08-01`.

Second, you may have deleted a secret, personal data, or injected text from the conversation. `"drop_block"` leaves the thinking in your stored history, so take it out yourself.

Third, thinking may be off, meaning `"disabled"` or `"between_tools"`. `"drop_block"` requires `type` to be `"adaptive"`, and switching to that would turn thinking on and add output tokens.